# How to give the Claude Code installer more memory

A memory shortage can stop a Claude Code install on a Linux server, where it appears as `Killed` with exit code 137. More memory is also one of the fixes for an install that hangs in a Docker Desktop build. The steps depend on where the installer runs.

## On a Linux server

1. Stop other processes to release the memory they hold.
2. If the server has limited RAM, add swap space, which is disk space used as overflow memory. The commands below allocate a 2 GB file, set its permissions, format it as swap and turn it on:

   ```bash
   sudo fallocate -l 2G /swapfile
   sudo chmod 600 /swapfile
   sudo mkswap /swapfile
   sudo swapon /swapfile
   ```

3. If possible, switch to a larger instance. Claude Code requires a minimum of 4 GB of RAM.
4. After any of these changes, run the installer again:

   ```bash
   curl -fsSL https://claude.ai/install.sh | bash
   ```

The first three steps are alternatives. Swap suits a server that has to stay small, since it allows the install to finish despite low physical RAM.

## In a Docker Desktop build

1. Open Docker Desktop and go to **Settings > Resources**.
2. Increase the memory limit.
3. Rerun the build.

This setting matters because Docker Desktop allocates memory to a virtual machine, and the containers that perform a build share that allocation.

## Confirm the result

Open a new terminal, or a shell in the built image, and run `claude --version`. A working install prints a version number.